**When you need a PyPI release from the last seven days**

Suppose your analysis in Claude Science (beta) depends on a Python package version that reached PyPI two days ago. Some installs will skip it, because releases under seven days old are held back as a guard against hijacking. First decide whether you trust that release. If you do, tell Claude the precise version and ask it to install that exact version without waiting. Without that trust, don't make the request.